The 1-hour cache duration for prompt caching on the Claude API gave nearly flat session costs in Anthropic's 20-issue triage tests, however often turns were paused. Claude Fable 5.1 averaged $3.09 USD per session with no pauses, $2.96 with 10% of turns paused, and $3.01 with every turn paused 6 minutes. For Claude Fable 5.2, the same three schedules came to $2.66, $2.82 and $2.61 USD, in that order.